**A gateway address is only a third of the request**

A golf resort's developer receives the host and port of the company's web gateway and considers the network side of a Claude Enterprise project finished. The project links Claude Enterprise to a tee-time server.

Any MCP tunnel install in Claude Enterprise that sits behind an HTTP forward proxy, new or existing, depends on three network arrangements:

1. The address of a forward proxy that allows the tunnel stack's connections to Anthropic. The developer should confirm that the gateway permits them.
2. A path for other outbound connections, such as image pulls. In the stack's proxy configuration, only connections to Anthropic use the forward proxy.
3. An entry for the forward proxy's egress address on the organization's IP allowlist. An organization with no allowlist skips this item.

The resort does keep an IP allowlist, so the developer asks for the gateway's egress address as well.